A browser can arrive at your authorization server already logged in to one account, and your connector may treat the person as logged out anyway. If they then sign in with Claude (a beta feature) as somebody different, you pick the account that the connection uses, log them in to it, and show its name on the permission screen where they allow access. One write is ruled out: the previously logged-in account must not receive the Claude `sub`, the identifier used for account lookup.